Each quarter, Nadia, an engineering director at a food delivery firm, reports how incident response is trending, which services cause the most trouble, and how heavy the load on responders is.

PagerDuty's analytics endpoints supply these figures, though they are available on some plan tiers only. According to the pagerduty-api skill in Anthropic's claude-tag-plugins repository, `POST /analytics/metrics/incidents/all` returns aggregate incident metrics: MTTA, MTTR and counts.

```json
{"filters":{"created_at_start":"<start>","created_at_end":"<end>","service_ids":["<id>"]},"aggregate_unit":"month","time_zone":"<zone>"}
```

`aggregate_unit` is `day`, `week` or `month`. For a per-service breakdown, Nadia sends the same body shape to `POST /analytics/metrics/incidents/services`. `POST /analytics/metrics/incidents/escalation_policies` gives a per-policy breakdown, and `POST /analytics/metrics/responders/all` returns responder workload metrics.